A VS Code user of Claude Code who sees permission requests before browser actions, even after connecting with `@browser`, is seeing intended behavior. To end the repeat requests, the user can allow the site for the session. The prompts come from Claude in Chrome, which Claude Code 2.1.296 brought in line with the terminal on October 9, 2026, so that all sessions ask.